Two switches should be on before the single-cell-rna-qc skill for single-cell RNA-seq quality control is added for an organization in Claude.ai: one for skills and one for code execution. On Team and Enterprise plans, verifying them is the Organization Owner's step. The owner finds them by typing "Skills" into the search in Organization settings and clicking the first result.